A translation agency's build pipeline is made of shell steps on GitHub Actions. One job must prove its identity to the Claude API, and the developer wants to get GitHub's signed proof using plain command-line tools.

Under Workload Identity Federation (WIF), that proof is GitHub's OIDC identity token, a JSON Web Token (JWT) that is exchanged for a short-lived Anthropic access token. In a job with the `id-token: write` permission, use two environment variables that the runner exposes. `ACTIONS_ID_TOKEN_REQUEST_URL` is the address to call, and `ACTIONS_ID_TOKEN_REQUEST_TOKEN` is sent as the bearer credential. The chosen audience goes on as a query parameter:

```yaml
- name: Fetch GitHub OIDC token
  run: |
    curl -sS -H "Authorization: Bearer $ACTIONS_ID_TOKEN_REQUEST_TOKEN" \
      "$ACTIONS_ID_TOKEN_REQUEST_URL&audience=https://api.anthropic.com" \
      | jq -r .value > /tmp/gha-jwt
```

`jq` extracts the `value` field from the response, and the JWT lands in `/tmp/gha-jwt`.